The prerequisites for offering zero data retention (ZDR) to end customers, the customers of a company building on Claude, are three:

1. An organization for end-customer traffic.
2. User profile IDs on requests: the company sends a user profile ID on requests for the end customers it offers ZDR to.
3. An admin who can accept the terms.

The first two don't have to be finished before the company gets the terms.